Kwame is writing a tool that logs what happens in his sales team's Zoom calls. He needs to know what his code receives when someone talks, types a message or shares a screen, and how to tell who did it.

Zoom's RTMSManager, shown in the Realtime Media Streams (RTMS) quickstart of the Zoom plugin for Claude, delivers media through handlers registered with `RTMSManager.on(...)`. The payload has two shapes. The `'audio'` and `'sharescreen'` events pass `{ buffer, userName }`, while `'transcript'` and `'chat'` pass `{ text, userName }`.

```javascript
RTMSManager.on('audio', ({ buffer, userName }) => {
  console.log(`Audio from ${userName}: ${buffer.length} bytes`);
});

RTMSManager.on('chat', ({ text, userName }) => {
  console.log(`[Chat] ${userName}: ${text}`);
});
```

Because all four events carry `userName`, Kwame can label every log line with a participant, reading `buffer` for audio and screen share and `text` for transcript and chat.